`contact_center_note:write` is the Zoom classic OAuth scope associated with one API, Update a note. Its name carries no `:admin` suffix, unlike the matching read scope `contact_center_note:read:admin`, which covers List notes, Get a note and List engagement notes. Both scopes concern Zoom Contact Center notes and are listed in the classic scopes reference of the Zoom plugin in anthropics/knowledge-work-plugins.